Before approving a change request, Oleg, who looks after a retailer's back-end services, wants to know what might break. A colleague plans to switch their API's Microsoft Entra ID app registration to v2.0 access tokens so that an MCP server URL on an unverified domain can be registered for a Claude connector. One of Oleg's services reads the `upn` claim from each token.

Setting `requestedAccessTokenVersion` to `2` affects every app that calls the API. Among the differences in the token claims, `iss` changes and ends in `/v2.0`, `aud` is the API app's Application (client) ID, and `upn` is absent by default. Rolling back is restricted: while the MCP server URL is registered, returning to v1.0 tokens needs a tenant administrator's exemption from Microsoft's identifier URI restrictions. Oleg should confirm that every validating service, including the MCP server, accepts v2.0 tokens first.